**Choosing between global, inference-profile and single-region routing for Claude in Amazon Bedrock**

Claude in Amazon Bedrock (the `bedrock-mantle` endpoint) comes with two endpoint types, global and regional. The choice turns on where requests may run and on price.

*Pick global when availability matters most.* A global endpoint routes dynamically across all available regions and adds no pricing premium. All 27 AWS regions for the service support it. The models that it serves are Claude Fable 5.1, Claude Fable 5, Claude Opus 5.5, Claude Opus 5, Claude Opus 4.8, Claude Opus 4.7, Claude Sonnet 5.5, Claude Sonnet 5, Claude Haiku 5.5 and Claude Haiku 4.5.

*Pick regional when you have a data-residency requirement.* A regional endpoint resolves to the single AWS region that you specify, and it costs 10 percent more than global. Seven regions are marked In-region only, meaning that they support direct single-region routing with no inference profile: `ap-northeast-1` (Tokyo), `ap-southeast-4` (Melbourne), `eu-north-1` (Stockholm), `eu-west-1` (Ireland), `us-east-1` (N. Virginia), `us-east-2` (Ohio) and `us-west-2` (Oregon).

*Pick an inference profile to span one geography.* An inference profile routes across multiple regions inside a geography, and four exist: US, EU, JP and AU.

*Check whether your region gives you a choice at all.* Ten regions offer global and nothing else: `af-south-1`, `ap-northeast-2`, `ap-south-1`, `ap-south-2`, `ap-southeast-1`, `ap-southeast-3`, `ca-west-1`, `il-central-1`, `me-central-1` and `sa-east-1`.